Elise, a backend developer, opens a blank `weather.py` and stalls on the first lines. She knows she wants to expose functions to an LLM but is unsure which class starts the server and where the error and result types live.

With the Python Model Context Protocol (MCP) SDK, version 2.4.0 or higher, the server instance is an `MCPServer` imported from `mcp.server`. `ToolError` comes from `mcp.server.mcpserver.exceptions`, while `CallToolResult`, `TextContent` and `ToolAnnotations` come from `mcp.types`:

```python
from mcp.server import MCPServer
from mcp.server.mcpserver.exceptions import ToolError
from mcp.types import CallToolResult, TextContent, ToolAnnotations

mcp = MCPServer("weather", version="1.0.0", subscriptions=False)
```

Here `"weather"` names the server and `version="1.0.0"` gives its version. The `subscriptions=False` argument keeps the server from claiming to send list-change notifications, which this weather server never does.